**A thorough, verifiable answer within minutes**

A person planning a team offsite, for example, may want a detailed answer quickly and also want to confirm where the findings came from. Easy-to-check citations attached to a thorough response, delivered in a matter of minutes, are what Claude provides through its Research feature. Paid users on Pro, Max, Team, or Enterprise can use Research on the web, in Claude Desktop, or in Claude Mobile, as long as they have web search switched on.